**How to keep the use case registry current during a triage**

In Anthropic's claude-for-legal repository, the use-case-triage skill of the ai-governance-legal plugin classifies proposed AI uses against a use case registry, the company's record of its positions. The skill gives Claude a routine for deciding when to propose a new row and when to revise an old one.

1. **Check whether the use is already running.** If someone says "we're already doing this", Claude states plainly that the request is retroactive triage. A deployment running without an assessment is treated as a gap to document, not to wave through.

2. **Search before classifying a deployed use.** Claude looks in the registry for an existing entry that covers the deployed version before it classifies from scratch.

3. **Prefer an update when an old entry has drifted.** According to the skill, retroactive triages often turn up a superseded entry whose conditions no longer match current practice. Updating that entry is usually the right follow-up, rather than adding a row. Where the retroactive result is conditional, the conditions should be confirmed in place now, not assumed.

4. **Propose a new entry when the classification is missing.** Under Step 6 of the skill, a no-match, or a near-match that revealed a gap, leads Claude to suggest an addition so that a repeat of the request gets a documented, consistent answer.

5. **Use the four-column row.** The proposed entry has this shape:

```
| [Use case description] | [Approved/Conditional/Never] | [Conditions if any] | [Reason if Never] |
```

6. **Name the destination.** Claude tells the user to add the row under "Use case registry" in `~/.claude/plugins/config/claude-for-legal/ai-governance-legal/CLAUDE.md`.